**So my app already has a service object that wraps an external API, and I'd love for a Claude tool to call it. With the Java SDK's tool runner, is the tool stuck with only what's in its input class?**

It can use your service directly. A `BetaRunnableTool` in the Anthropic Java SDK pairs the input class with a function, and since that function is a lambda, it has access to objects from your application, such as an API wrapper or a database client. The input class describes what Claude sends, and the lambda does the work.

```java
WeatherService weatherService = new WeatherService();

BetaRunnableTool getWeather = BetaRunnableTool.of(
    GetWeather.class,
    input -> BetaToolResultBlockParam.Content.ofString(
        weatherService.currentWeather(input.location, input.unit)));
```

`WeatherService` stands for your existing class, whose `currentWeather` method returns a `String`. `GetWeather` has public `location` and `unit` fields. The tool runner (beta) invokes the lambda whenever Claude calls the tool.